**Q: My Claude Code plugin's stdio MCP server failed to connect, so I quit right away and relaunched with `claude --debug` to catch the error. The server didn't even try to start this time. What's going on?**

You relaunched inside a 15-minute window. When a connection to a plugin's stdio MCP server failed less than 15 minutes before you ran `claude --debug`, Claude Code doesn't start that server in the new session.

You can start it by hand. In the new session, run `/mcp`, open the server's menu, and select **Reconnect**. After that, open the debug log at `~/.claude/debug/<session-id>.txt` to read the error the server printed while starting. The `--debug` flag doesn't write to the terminal, so the file is the place to look.